`-v` and its long form `--verbose` add two things to the plan that `ant apply` prints before syncing files with the Claude API: resources that are unchanged, and the full values of fields. Either spelling works with this `ant` CLI command, and the flag affects what the plan displays.

```bash
ant apply -v
ant apply --verbose
```